**Briefing: access and approval in BillingMart's MCP server**

*Subject.* BillingMart's MCP server supplies Claude with tools that act on a BillingMart billing workspace. This briefing sets out the controls described in the plugin's Claude marketplace listing.

*Signing in.* The connection is made through OAuth, a standard for authorizing one service to act in another, and the permissions granted are scoped. Every tool works inside the access rights that the connected user already holds in BillingMart.

*Writes and approvals.* The listing separates two kinds of action. A write produces a draft. An action that would send a communication or move money is turned into a request, which waits for human approval in BillingMart.

*Tools whose names concern payments and administration.* Besides its invoicing, client and reporting tools, the server lists these:

- `charge_saved_method`
- `activate_live_gateway`
- `billing_status`
- `ai_credits_status`
- `automation_upcoming`
- `create_api_key`
- `cancel_workspace_deletion`

The access rule covers these seven as it covers every other tool: each is bounded by the connected user's existing rights. Where a call would move money, the approval rule applies as well, so the result is a request for a person to approve.

*Testing.* Sandbox workspaces are supported, which lets a team exercise the tools without any effect on live customers. The listing also states that the server is built on BillingMart's first-party API.